Just to look at her eval results, the developer of a knitting-pattern explainer starts a small web server, and her page pulls a charting library and a typeface from public hosts. She would prefer to double-click one file.

A custom page for Claude's eval and hillclimb workflow, meaning one written in addition to the builder's `report.html`, loads nothing from the network. CDN scripts, fonts and images are all excluded. The page also includes a `Content-Security-Policy` meta tag with the policy below, so that embedded content cannot fetch anything either:

```
default-src 'none'; script-src 'unsafe-inline'; style-src 'unsafe-inline'; img-src data:
```

She moves her chart code and styles inline, drops the remote font, and converts images to `data:` URIs. The page then opens directly from `file://`, and the eval data stays on her machine.